**Q: Which skills, commands and agents come with the StoreConnect Agent Skills plugin?**

The Claude marketplace listing for StoreConnect Agent Skills shows six skills, three slash commands and five agents.

Skills:
- `storeconnect-apex-integration`
- `storeconnect-components`
- `storeconnect-controllers`
- `storeconnect-debug-performance`
- `storeconnect-forms`
- `storeconnect-liquid`

Commands:
- `/sc-auth`
- `/sc-publish`
- `/sc-theme-review`

Agents:
- `sc-pos-developer`
- `sc-salesforce-manager`
- `sc-store-designer`
- `sc-theme-developer`
- `sc-theme-reviewer`

The names follow a pattern: the skills begin with `storeconnect-`, the commands begin with `/sc-`, and the agents begin with `sc-`. The three command descriptions also point to skills that are not among the six above, namely `storeconnect-platform`, `storeconnect-sync-deploy` and `storeconnect-theme-review`.